**Q: I'm brand new to Claude Code. A tutorial told me to use `/plugin`, but I can't find a program by that name on my machine. Where does it live?**

There is no program to find. `/plugin` is a Claude Code command that works inside a running Claude Code session, where it opens an interactive panel. Your shell knows nothing about it, so entering it at a shell prompt fails.

Start Claude Code first:

```shell
claude
```

Once the session is up, type this at the Claude Code prompt:

```text
/plugin
```

The interactive panel opens from there.